Oldest first is the usual order for project data in Anthropic's Compliance API for Claude Enterprise. The earliest-created project leads the project list, and the attachment with the earliest `created_at` leads an attachment list, with `id` settling the order when timestamps are equal. If attachments instead arrive ordered by file path, that is how the new projects experience, where Claude works in remote sessions, sorts them. These orderings belong to the List projects and List project attachments endpoints.